**Adding to a request versus abandoning it in Claude Managed Agents**

People change their minds mid-conversation in two ways. Sometimes they extend a request, and sometimes they withdraw it. Managed Agents has a different mechanism for each.

Extension uses more `user.message` events. In this TypeScript sketch, `openStream` and `sendMessage` are the application's own helpers, which open the session's event stream and send one message:

```ts
const stream = await openStream(sessionId);
await sendMessage(sessionId, "Summarize the README");
await sendMessage(sessionId, "Actually also check the CONTRIBUTING guide");
await sendMessage(sessionId, "And compare the two");
```

The three messages enter one session and are handled in the order sent. Reading `stream` shows the agent responding to them as a coherent turn. (A `user.message` returns a 400 at a budget pause. It also does so while a call is waiting on the client, though with async tools it is usually accepted there.)

Withdrawal needs something faster, because a message reading "nevermind" would be processed after the messages ahead of it. The application maps such commands to an interrupt:

```ts
await client.beta.sessions.events.send(sessionId, {
  events: [{ type: 'user.interrupt' }],
});
```

This event skips past pending user messages, the agent halts mid-task, and the session is forced into `idle`. The exception is a session paused at its budget (`stop_reason: budget_reached`), which accepts the interrupt and ignores it.

An interrupt carries no explanation, and the agent does not see it as a message. A user who says "stop, look at the changelog instead" has therefore asked for two events: the interrupt, and then a follow-up `user` event that gives the new instruction.